**True or false? A self-check for operators upgrading self-hosted Claude Managed Agents**

**"Our own authorization service denies an action today, so it stays denied on 0.20.0."**
False. When your own authorization service (a policy engine) replaces the built-in roles, 0.20.0 presents it with renamed actions and with narrower actions split from older ones. Denying an old name doesn't deny the new one, so access can widen silently. Update the service before the servers.

**"A rule that allows every `list` action needs another look."**
True. Each rule that matches actions by a pattern needs review, and on 0.20.0 that particular rule lets people read each other's memories.

**"Our provider manages PgBouncer, so switching it to session mode needs nothing from us afterward."**
False. If the PgBouncer pooler changes mode without restarting, some API requests fail and sessions can stop answering for several minutes unless you restart the servers right after the change. On Kubernetes, run:

```bash
kubectl -n cma-server rollout restart deployment -l anthropic.com/role=server
```

**"A database username such as `team:app` is acceptable."**
False. After an upgrade from any release, the server starts only if the username has no `:`.

**"The database password may live in `PGPASSWORD`."**
True. It may also follow the username in a URL or sit in the `password` key. It may not appear as `password=` inside another value.

**"Quotes around a password are always optional in a `key=value` string."**
False. When another key follows `password` or `sslpassword`, single quotes are required, and each quote or backslash in the password needs a backslash escape. Otherwise the server won't start.